`error.details.error_code` is the response body field that identifies errors specific to Create Skill Version, the beta Claude API method at `POST /v1/skills/{skill_id}/versions`. Its value is a code such as `storage_quota_exceeded` (HTTP status 400) or `cmek_context_unavailable` (HTTP status 503). Besides these specific codes, the endpoint can return the general HTTP errors that any Claude API method can return.